Claude Managed Agents, part of the Claude Platform, gained four new features that Anthropic introduced at its Code w/ Claude SF 2026 developer conference: dreaming, multiagent orchestration, outcomes, and webhooks. Anthropic aimed the additions at helping teams build and deploy cloud-hosted agents at scale. Its recap dated May 12, 2026 said the four features were available to all developers.